**Will a replay by the Claude SDK thread helper strip the `cache_control` on my system prompt and tools?**

No. `system`, `tools`, the top-level `cache_control`, and your newest messages all go out exactly as you gave them. What the helper for message threads (beta) removes is narrower: the `cache_control` breakpoints on earlier turns, whenever it sends those turns again. A replay is one such case, for example after a continue request returns `thread_not_found` and the helper resends the whole conversation in a new create request. The first turn of a copy made with `thread.fork()` is another. A breakpoint on a message from three turns back is therefore absent from the replayed request, while one on the message you're sending now is kept.